An insurance broker's quoting desk runs on a Priority Tier commitment, and the same company pushes last quarter's claim notes through the Batch API every weekend. A manager who heard that Claude can write replies up to 2.5 times quicker asks engineering to switch that on for both.

The feature she means is fast mode on Claude Platform, enabled in the Messages API with `speed: "fast"`. It raises output tokens per second by up to 2.5x at premium pricing. Neither of her workloads qualifies. Fast mode is not available with the Batch API, so the weekend job is out. It is also not available with a Priority Tier commitment, so the quoting desk's committed traffic is out too.

Engineering can plan fast mode only for requests that avoid both, on a supported model such as Claude Opus 5.5 (`claude-opus-5-5`).